**Decision fields of `SyncHookJSONOutput` (Claude Agent SDK, Python)**

`SyncHookJSONOutput` is the synchronous type that hook callbacks return in `claude-agent-sdk`, and three of its optional keys are decision fields. `decision` is typed `Literal["block"]`, so `"block"` is the single value it accepts. `reason` is a string giving the reason for the block. `systemMessage` is a string shown as a warning message for the user.

```python
decision: NotRequired[Literal["block"]]
systemMessage: NotRequired[str]  # Warning message for user
reason: NotRequired[str]  # Reason for the block
```